**Reviewing a teammate's pull request titled "Migrate to Claude Fable 5.2." The whole Python diff is below. Approve?**

```python
model = "claude-fable-5-1"  # Before
model = "claude-fable-5-2"  # After
```

The edit is correct, and it's how a move from Claude Fable 5.1 begins, but the title claims more than the diff does. Ask for five answers first:

1. If your code builds `messages`, does it edit earlier history?
2. Does a router or fallback move conversations between models? Most models can't read Claude Fable 5.2's thinking blocks.
3. Is `computer_20251124` declared outside Amazon Bedrock? It returns a 400 there; use `computer_toolset_20260801`.
4. With the advisor tool and a Claude Fable 5.2 executor, is the advisor's `model` `claude-fable-5-2` or `claude-mythos-5-2`?
5. Were evals rerun, with an effort sweep starting at the default, `high`?